A lifecycle marketing manager at an outdoor retailer hears that a welcome sequence for new customers may not be behaving as planned. She already works in Claude most of the day and would like to look into the problem from there.

Her team runs its messaging in Adobe Journey Optimizer (AJO), and the Claude marketplace on claude.com lists a plugin of the same name. The Adobe Journey Optimizer plugin lets users inspect, summarize and troubleshoot four kinds of AJO objects directly from Claude: journeys, campaigns, offers and channel configurations. The welcome sequence is a journey, so it falls within that scope, as do the campaigns, offers and channel configurations around it.

To start, she opens the Adobe Journey Optimizer listing in the marketplace and selects "Add to Claude". The listing notes that the AJO MCP server behind the plugin is in beta.